**Custom paths, cancellation and tool confirmation in the Claude Code SDK**

Searching custom paths from the Claude Code SDK became possible in version 1.0.82 through the `additionalDirectories` option, which shipped together with request cancellation support. Tracking of permission denials, along with session support, dates from 1.0.77. Back in 1.0.59, developers could first specify env for the spawned process and confirm tool use with a callback named `canUseTool`.